When a developer uses Claude Code in `vscode` in the morning and in `tmux` in the afternoon, the Claude Code Analytics API can list that developer more than once for the day. Reading only the first match would then undercount the activity. The correct daily figure comes from grouping by `actor` (the user or API key) and summing the metrics, because each record covers just one combination of dimension values.